**`user_profile_id` as the sole grouping**

`user_profile_id`, used as the only grouping in a Usage and Cost Analytics API request, gives a Linked billing app a per-customer breakdown. It works on the usage endpoint and on the cost endpoint. The request must also omit `time_bucket_width`. The response then contains one row for each user profile that had usage in the time range; profiles without usage in that range get no row. Linked billing is a feature of Claude Platform OAuth, a Beta Service, and its details can change during the beta.